**Q: My federation rule isn't matching. I put the first half of the token's subject in `subject_prefix`. What did I miss?**

Probably the trailing `*`. In a Claude API Workload Identity Federation rule, a `subject_prefix` without a `*` at the end must equal the whole subject, so half a subject won't match. Either end the value with `*` or write out the entire subject.

Before you add the asterisk, check what the prefix covers. It should name your organization or project, and also the branch or environment. Use `subject_prefix` only if your issuer always writes the subject in the same format. If the format varies, match on `claims` that identify the workload instead.